**I want token counts and the reason generation stopped when I test from the terminal. Does `ant messages create` show those, or only the answer text?**

Both appear, because `ant messages create` in the `ant` CLI returns the entire Claude Messages API object. Token counts are under `usage` (`input_tokens`, `output_tokens`), and `stop_reason` holds a value such as `end_turn`. The reply itself is in a `content` block whose `type` is `text`. An abridged example:

```json
{
  "model": "claude-opus-5-6",
  "id": "msg_01YMmR5XodC5nTqMxLZMKaq6",
  "type": "message",
  "role": "assistant",
  "content": [
    {
      "type": "text",
      "text": "Hello! How are you doing today? Is there something I can help you with?"
    }
  ],
  "stop_reason": "end_turn",
  "usage": { "input_tokens": 27, "output_tokens": 20 /*, ... */ }
}
```

The object also carries `model`, `id`, `"type": "message"` and `"role": "assistant"`.